Edit-style prompts, in the QuickDesign skill's avatar reference (quickdesign plugin, anthropics/claude-plugins-community), name the uploaded avatar as `@Image1` and request one change to it:

```
Edit @Image1: add a sneaker held in her right hand. Keep everything else identical.
```

According to the reference, this wording nudges `nano-banana-2` toward modifying the existing pixels in place and touching only the requested region. The photo's lighting, grain, color cast, slight blur and "phone selfie" quality are preserved, so the result looks like the user edited their own photo.